**Decision guide: keep-alive requests or the 1-hour cache, by Claude model**

A conversation that pauses for more than 5 minutes can hold its prompt cache on the Claude API in two ways. It can buy the 1-hour cache duration, or it can keep the default 5-minute cache warm with keep-alive requests, which replay the previous request and cost little more than a cache read. The read price therefore matters, and it differs by model.

| Model | Cache read, as a multiple of input price |
| --- | --- |
| Claude Haiku 5.5 | 0.1x |
| Claude Opus 5.5, Claude Sonnet 5.5 | 0.05x |
| Claude Fable 5.1, Claude Fable 5.2 | 0.025x |

**Claude Fable 5.1 or Claude Fable 5.2.** Keep the 5-minute cache warm when pauses run for minutes. Choose 1 hour when pauses run toward an hour and few exceed it.

**Claude Opus 5.5 or Claude Sonnet 5.5.** Use keep-alive requests when only 1 or 2 gaps in 20 fall between 5 minutes and an hour and none lasts more than about half an hour. At default effort, Anthropic measured savings over the 1-hour duration of 8% to 13% on Claude Opus 5.5 and 8% to 16% on Claude Sonnet 5.5. If a pause over 5 minutes precedes every turn and few pauses exceed an hour, choose 1 hour: keep-alive cost a few percent more at 6-minute pauses and over 50% more at 45-minute pauses.

**Claude Haiku 5.5.** Follow the any-model rule. Relative to the input price, each keep-alive costs twice what it does on Claude Opus 5.5 and Claude Sonnet 5.5.

**The any-model rule.** Use 1 hour once about 1 gap in 20 or more between consecutive requests lands between 5 minutes and an hour, with few gaps over an hour. A matching rule that names your model overrides it.